A programming instructor is building a lesson on text encodings and wants students to see the placeholder symbol that appears when a character gets lost. He types the symbol straight into his HTML and asks Claude Code to publish the lesson as an artifact. Claude Code refuses, reporting that the file has the replacement character `U+FFFD` at a given line and column.

Claude Code rejects a file whose text contains that literal character, which is usually left where an earlier edit or paste lost something. To show it on the page intentionally, he writes it as `&#xFFFD;` in the HTML:

```html
<p>A lost character shows up as &#xFFFD; in the text.</p>
```

With every literal occurrence swapped for `&#xFFFD;`, the file no longer contains the character that caused the refusal, and he can have Claude publish again.